**Can I make the on-disk copy of a read-only store untouchable too?**

*We keep reference notes in a memory store attached with `access: "read_only"`, on Claude Managed Agents (beta) with self-hosted sandboxes. I know the store is safe from uploads, but I'd really like the agent's local copy to stay pristine during the session as well. How?*

Remove the routes that bypass the read-only check. Disable the `bash` tool for that agent, and don't give it any custom tool or MCP server that writes to the sandbox's filesystem.

Both steps matter, because neither shell commands nor those tools are blocked locally. The `write` and `edit` tools need no change, since they already refuse to modify files in a read-only store's directory. Avoid mounting a read-only volume at the store's path, because that makes the work item fail.